**Q: Snowflake says my table doesn't exist, but I'm sure it was created as my_table. What should I look at first?**

Check the quoting. Snowflake uppercases unquoted identifiers, so `my_table` and `MY_TABLE` name the same object. A quoted lowercase name, `"my_table"`, is a different object from both. If the table was created under the quoted lowercase name, an unquoted reference resolves to `MY_TABLE` and misses it, and the reverse mismatch misses as well. The Snowflake SQL API v2 reference in the snowflake-api skill of Anthropic's claude-tag-plugins repository gives exactly this advice: when a table "doesn't exist," check quoting first.